**Where do I approve the embedded sites for my custom connector's MCP App? My open view reports an empty list.**

For a custom connector, which a user adds to Claude by URL, Claude shows the origins in one of two places. One is the approval request for the tool that opens the view. The other is a review that you open from a line beside the view, which is where to go if no approval request lists them.

Allowed origins then appear in `app.getHostCapabilities()?.sandbox?.csp?.frameDomains`. A view that opened before you allowed them gets an empty list, which may explain yours. Embedded sites for custom connectors are limited to some organizations and conversations. Where they aren't available, Claude blocks the origins and usually doesn't ask.